**Code review: porting a Python coding agent from Claude Opus 4.1 to Claude Opus 5.6**

The pull request switches the agent's Messages API calls to `claude-opus-5-6` and changes nothing else. It keeps this tool list:

```python
tools = [{"type": "text_editor_20250124", "name": "str_replace_editor"}]
```

**Blocking: text editor version.** Claude Opus 5.6 won't take this entry, since `text_editor_20250728` is the single text editor version it accepts. Both the type and the name change:

```python
tools = [{"type": "text_editor_20250728", "name": "str_replace_based_edit_tool"}]
```

The agent's tool handler also implements the `undo_edit` command. Please delete that code as part of this change.

**Blocking: context window handling.** The agent currently relies on a 400 error to learn that a conversation has grown too large. Claude Opus 4.1 returns that error when input plus `max_tokens` exceeds the context window and the `model-context-window-exceeded-2025-08-26` beta header is absent, as it is in this codebase. Claude Opus 5.6 behaves differently: if the input fits, the request is accepted. When the response fills the window, it stops with `model_context_window_exceeded`, which this agent never inspects. Add a check after the call:

```python
response = client.messages.create(...)

if response.stop_reason == "model_context_window_exceeded":
    # Handle context window limit appropriately
    pass
```

Replace the placeholder with the agent's own handling before merging.

**Non-blocking: code execution version.** A second module declares the code execution tool as `code_execution_20250522`. For a migration from Claude Opus 4.1 to Claude Opus 5.6, consider moving it up to `code_execution_20260521`.